**We're on a Team plan. I assumed unified Claude would just show up for everyone automatically. Doesn't it?**

It doesn't. Unified Claude, the public beta announced on October 8, 2026 that makes chat and Cowork one place to work, is off by default. Someone with the Owner or Primary Owner role has to turn it on. That person goes to Organization settings > Capabilities and enables the setting named "Chat and Cowork unified (beta)". Doing so turns the feature on for the whole organization. The same default and the same step apply to both Team and Enterprise plans.